**Connector approved for the Connectors Directory, no Publish button on my screen. Now what?**

Ask someone else in your organization to publish it. When **Publish** doesn't appear for you on an approved connector's page in the developer portal at claude.ai/directory/manage, the people to go to are an organization Owner or anyone who holds the **Directory** permission. Either one can publish the connector, which is the step that lists it in Claude's Connectors Directory.

Check one other condition while you're there. A listing set up with **Multiple URLs** or **URL pattern**, the options under **Users connect to different URLs**, can be published only after it has the **Verified** label.